**Q:** I've searched the action list for Claude Platform on AWS and can't find anything like `GetBatchResults`. Which permission downloads a finished batch's output?

**A:** The action you want is `aws-external-anthropic:GetBatchInference`. One IAM action authorizes two Message Batches routes:

```text
GET /v1/messages/batches/{id}
GET /v1/messages/batches/{id}/results
```

The first returns the batch's metadata and the second downloads its results. Because they share an action, any principal allowed to check on a batch can also pull down what the batch produced. The `Get*` wildcards in the managed policies `AnthropicReadOnlyAccess`, `AnthropicInferenceAccess` and `AnthropicLimitedAccess` include `GetBatchInference`, so holders of those policies can download results too. CloudTrail classifies both routes as Data events.